`onUserNetworkStatusChanged` is the real-time callback that the `QualityMonitor` example class overrides in the Zoom plugin for Claude's Windows Meeting SDK service-quality guide. Its parameters are a `MeetingComponentType type`, a `ConnectionQuality level`, an `unsigned int userId` and a `bool uplink`. When `level <= Conn_Quality_Bad`, the override logs an alert about poor network quality for that `userId`. A comment marks the spot where a UI notification could be triggered.

```cpp
void onUserNetworkStatusChanged(
    MeetingComponentType type,
    ConnectionQuality level,
    unsigned int userId,
    bool uplink
) override {
    if (level <= Conn_Quality_Bad) {
        std::cout << "[ALERT] Poor network quality for user " << userId << std::endl;
        // Could trigger UI notification here
    }
}
```